**Q: I just folded my first subagent using Anthropic's single-agent-loop-kit. How do I start measuring it?**

A fold turns a subagent into a skill and tools inside the main agent, and step 3 of the kit (GitHub repository anthropics/single-agent-loop-kit) scores it on the same eval as before. Run the eval as the next variant, meaning the next scored version of the system. Write `change.md` in that variant's directory, with the first line saying what changed. Then compare it with the last variant that was kept:

```bash
python3 <skill folder>/scripts/compare.py .claude/hillclimb/<flow> <last kept variant> <this variant>
```

The reference point is the last kept variant, so a variant you tried and reverted is not the one to compare against.